Three asides ago, Claude Code told a robotics student which calibration constant the project uses. She can see that question in the dimmed list above the current answer and wants to reread the reply, but holding Shift with the arrow keys does nothing in her terminal.

The overlay for `/btw`, the side-question command, lets her step between the current answer and earlier `/btw` answers. `Shift+Left` moves to older answers, and `Shift+Right` returns toward the current one. Some terminals don't report `Shift` with arrow keys, so `[` and `]` do the same job, and they are the keys for her to use. `Tab` and `Shift+Tab` cycle through the same answers.

Stepping between answers requires Claude Code v2.1.257 or later, so an older installation is the other thing to check if none of these keys respond.